**Q: Can someone walk me through the life of an MCP webhook subscription, from start to shutdown?**

The Model Context Protocol (MCP) Events extension (SEP-3415, created 2026-10-05, status Final) describes four stages:

1. The client calls `events/subscribe` with `{name, arguments, delivery: {url, secret}, cursor, ttlMs}` and receives `{id, refreshBefore, cursor, truncated}`.
2. As events occur, the server POSTs `{eventId, name, timestamp, data, cursor}` with a Standard Webhooks signature to the webhook endpoint, which answers 200 OK.
3. Before each `refreshBefore` (the expiry time the server granted), the client calls `events/subscribe` again with the same subscription key to refresh the TTL.
4. To finish, the client calls `events/unsubscribe {name, arguments, delivery: {url}}`, or stops refreshing and lets the TTL expire.

A subscription granted no expiry cannot lapse that way and persists until `events/unsubscribe` or server-initiated termination.